A junior developer has inherited the task of adapting a sample server to her firm. The folder holds several Python files, and she wonders which ones she is supposed to touch.

The sample is the Python reference for the Claude in Office `/bootstrap` endpoint, which returns skills and MCP servers per employee, in Anthropic's `anthropics/financial-services` repository. Its README says that everything you need to change lives in `config.py`, and that `app.py` should not need edits. Her work is therefore in `config.py`: the `SKILLS` and `MCP_SERVERS` catalogs and the `RULES` table.

The README gives one exception. The server reads group membership from the `groups` claim of the caller's Entra ID token. If her firm's tenant doesn't emit that claim, she swaps the `groups = ...` line in `app.py` for a lookup against the internal directory.